**Two families of cost levers on the Claude API**

Every way of lowering a Claude API bill can be sorted with one test: does pulling this lever change what the model can do? The answer divides the levers into free wins and tradeoffs.

| | Free wins | Tradeoffs |
|---|---|---|
| Members | Prompt caching, input-token hygiene, loop hygiene, output-token hygiene, batch processing | Budgets, effort, model choice, multi-model architectures |
| Effect on output quality | None | Cost is exchanged for intelligence |
| Place in a cost pass | First | Last |

The ordering in the last row follows from the risk in the middle row. A tradeoff can be overshot. A budget set too tight, an effort level set too low or a model too weak for the job gives up quality, and the free wins never put that quality at stake. Working through the free wins first means that the quality-neutral savings are collected before any capability is surrendered.

Two members of the first family deserve a closer look. Prompt caching is a standing setting: it goes in early and is left on for good. Input-token hygiene covers the tokens sent to the model, and it includes an audit of the prompt surface, which consists of prompts, skills and tool descriptions. The claude-api skill exposes that audit by itself as the `prompt-audit` subcommand. The skill's wider `cost-optimize` workflow runs the same audit as one sub-lever of input hygiene.

Applying the test to a concrete list is quick. Auditing a tool description is a free win and can start now. Splitting work between two Claude models is a multi-model architecture, so it waits until the free wins are done.